**Copying an example from the Claude docs into a Google Cloud project**

Examples written for the Claude API set up a client that reads an API key, while Claude Models on Google Cloud (Anthropic managed) authenticates with Google credentials. Fixing that mismatch takes two edits at the top of the example: the import and the line that creates the client. A Python example ends up starting like this, with the beta `AnthropicGoogleCloud` client:

```python
from anthropic import AnthropicGoogleCloud

client = AnthropicGoogleCloud()
```